**Remaining steps after removing a grant's MCP entries**

Workload authorization grants (beta) in self-hosted Claude Managed Agents need three more actions to stop an agent once its MCP server entries are removed:

1. Have the authorization server refuse the agent and its subagents, and revoke their tokens.
2. Restart your servers.
3. Revoke any other vault credential for that MCP server where it was issued.

Until all servers have restarted, a held token works again if the entry comes back. The procedure stops the agent only; its author can use other allowed agents.